**Moving from `bedrock-runtime` to `bedrock-mantle`: what changes in Ruby?**

*Service currently calls Claude via `InvokeModel` on Amazon Bedrock. We're switching to the `bedrock-mantle` endpoint. Does the client class stay?*

The class changes, and so does the AWS gem that it requires. The Anthropic Ruby SDK pairs them like this:

| Bedrock endpoint | Client class | Required gem |
| --- | --- | --- |
| `bedrock-runtime` (the `InvokeModel` API) | `Anthropic::BedrockClient` | `aws-sdk-bedrockruntime` |
| `bedrock-mantle` | `Anthropic::BedrockMantleClient` | `aws-sdk-core` |

For your switch, replace `Anthropic::BedrockClient` with `Anthropic::BedrockMantleClient` and make sure that `aws-sdk-core` is available to the application. Any code that continues to call the `InvokeModel` API on `bedrock-runtime` should stay on `Anthropic::BedrockClient` and keep `aws-sdk-bedrockruntime` installed.